**Q: We're moving our Claude app to Google Cloud, or maybe Foundry. We change effort between turns with a system message. Do we lose any models by leaving the Claude API?**

You keep the full list on three of those options. Claude Models on Google Cloud (Anthropic managed), Claude Models on Google Cloud (Google managed) and Microsoft Foundry (hosted on Anthropic) all offer per-message effort, the feature you're describing, in beta for the Messages API. Their models match the Claude API's ten: Claude Fable 5.2, Claude Mythos 5.2, Claude Fable 5.1, Claude Mythos 5.1, Claude Opus 5.6, Claude Opus 5.5, Claude Opus 5, Claude Sonnet 5.6, Claude Sonnet 5.5 and Claude Haiku 5.5. Watch the hosting option on Foundry, since Microsoft Foundry (hosted on Azure) supports only five of those models. The beta value is `mid-conversation-output-config-2026-07-01`.